A retired electrician likes to read the parts list before installing anything. His daughter suggested linking his money accounts to Claude, and he wants to know how many functions the connection offers and what they are called.

For OnePay accounts, the answer is on the OnePay page of the Claude marketplace, at claude.com/marketplace/plugins/onepay. Under the heading "Tools," the page names the functions that come with the integration. There are 20, and every name begins with `get_`. Two examples:

```
get_user_accounts
get_account_features
```

The pattern holds from the first entry, `get_account_features`, to the last, `get_user_accounts`, with names such as `get_credit_score` and `get_savings_goals` in between. The page gives the tool names without individual descriptions. It describes the integration as a whole as a way to get answers about OnePay accounts from Claude.